Whenever something changes about the keg-tracking service that Claude calls from Slack, a craft beer distributor's developer removes the stored login and builds it again from scratch, even for a new label or a narrower URL path.

The Claude Tag API has an update operation that edits the login in place. The API is in beta and available to Claude Enterprise organizations only. The login is a credential in a Claude Tag Bundle, which holds secrets for outside services. Updating serves two purposes: rotating the secret, and changing the credential's name, hosts, or paths. It needs an Enterprise Admin API key with `write:claude_tag`, and an API update keeps the credential's ID.

Some updates must also send the secret, and adding a host is one of them. No response from the API holds the secret, so the developer needs their own copy for such a change. Read-only credentials can't be updated through the API.